A café owner who uses Xero is about to close March with Claude for the first time and asks where the headline profit numbers will come from. The Xero reference in the month-end-prep skill of Anthropic's Small Business plugin has Claude call `get_profit_and_loss` for the target month, from its first day to its last. The report is pulled on accrual basis unless the owner runs cash. Four fields carry forward, the same ones as on the QuickBooks path: total revenue, gross profit, net income and total operating expenses.

One check belongs before this first run. The reference states that its tool names come from the Xero connector's published surface, and that each should be confirmed against the connected server before the first live close.